Standard pricing is what a Claude 4.6 or later model costs on Claude Platform on AWS when the inference geography is left at its default:

```
inference_geo: "global"
```

Restricting inference to the US multiplies the price by 1.1, so a million base input tokens on Claude Opus 5 go from $5 to $5.50. The setting that triggers this multiplier is the `inference_geo` parameter with the value `"us"`.